A fitness app's developer is writing a checker that inspects each Claude request before it joins a bulk job generating workout descriptions. Listing everything that is allowed seems endless.

Listing what is disallowed is much shorter. The Message Batches API takes almost any request the Messages API takes, and only a few items return a validation error:

- `stream: true`
- `speed` (Fast mode)
- `fallbacks` (server-side fallback)
- `max_tokens: 0` (a batched request needs at least `1`)
- `status` on a `tool_result` block (async tools)
- the `wait_20261101` tool (async tools)
- `server_timeout_minutes` (Server timeout, beta)

The fitness app's checker can flag a request that contains any of these seven and send it back for editing. Vision, system messages, multi-turn conversations, extended thinking and all server tools are accepted in batches.